Some machines cannot run NVIDIA OpenShell's host binaries, and a Mac with endpoint protection is one example. For those machines, Anthropic's claude-quickstarts repository offers a path whose only local prerequisites are four tools: Docker, `jq`, Python and the `ant` CLI. No OpenShell software is installed on the host, and the sibling `../openshell` demo does not have to be run beforehand. That path is the containerized gateway, covered under "Appendix: running the gateway in Docker" in the README of `managed-agents/self-hosted-sandboxes/openshell-policy`.